Safety Cases are records that your team reviews in the Enterprise Frontier Safeguards (EFS) beta. Each one holds identifiers and details, for example its status, timestamps, policy categories, and any enforcement action taken. It also carries references to the related Transcripts, which are the readable copies of prompts and responses. The prompts and responses themselves are never part of a Safety Case.